**Customers on our site often open a product page in a new tab. I've heard a Zoom Cobrowse session can carry over to it. Is that right?**

Yes. The Zoom Cobrowse SDK has multi-tab session persistence, which keeps the session going when the customer opens new tabs. The zoom-cobrowse-sdk skill in the partner-built Zoom plugin configures it in the settings object like this:

```javascript
const settings = {
  multiTabSessionPersistence: {
    enable: true,
    stateCookieKey: '$$ZCB_SESSION$$'  // Cookie key (base64 encoded)
  }
};
```

`enable: true` activates the feature. `stateCookieKey` is the cookie key, noted in the skill as base64 encoded, and the example value is `'$$ZCB_SESSION$$'`.